With only a few minutes to spare, a small business user can still finish a Claude Academy tutorial. Four minutes is enough for "Get started in Claude Cowork in three steps" or "Getting started with connectors". Five minutes covers "Getting started with Claude" or "Choosing between Claude Cowork or Chat". Seven minutes fits "Choosing a Claude model for knowledge workers" or "Intro to Projects". These six tutorials are part of the collection named "Claude for small business".